**What is kept and what is deleted after speaking a prompt**

A spoken prompt in a Claude mobile app produces two kinds of data, and they are handled differently. The recording of the user's voice is deleted once the speech has been turned into text, while the chat's text remains for as long as Anthropic's retention periods specify. These terms cover the dictation feature under Anthropic's commercial products (Claude for Work and the Anthropic API are examples). Consumer products are described separately.